**Q: Hi, I'm fairly new to Claude! I've got a long conversation about planning my garden, and I'd love to give it a title I'll recognize later. I assumed titles were fixed. Is there any way to change one?**

Titles aren't fixed, and you can change this one in three steps. Open your garden conversation, click its current name at the top of the screen, and choose "Rename" from the options that show up. This works in Claude's consumer products, such as the Free, Pro and Max plans. You'll see "Delete" among the same options, so pick "Rename" to keep the conversation and change only what it is called.